Before linking Claude to an outside company's tools, a user should read that provider's terms, examine its security practices, and proceed only if the server is one they trust. The review is done server by server and comes ahead of the connection. This guidance applies to remote MCP servers, the third-party services that developers reach over the MCP protocol using the MCP connector in the Claude API.